A developer maintains a bot that fixes typos in a documentation repository by editing files. It was written for Claude Opus 4.1 and has a handler that reverses the last edit on request. She wants to move it to Claude Opus 5.6.

File editing goes through the text editor tool, and Claude Opus 5.6 accepts only one version of it: `text_editor_20250728`. Both the type and the name in her declaration change, as this Python code for the Messages API shows:

```python
# Before
tools = [{"type": "text_editor_20250124", "name": "str_replace_editor"}]

# After
tools = [{"type": "text_editor_20250728", "name": "str_replace_based_edit_tool"}]
```

Her handler for reversing edits relies on the `undo_edit` command. Any code that uses that command has to be removed as part of the migration from Claude Opus 4.1.